**Malformed values in `sshHostAllowlist`**

`sshHostAllowlist` is the managed setting that lists hostname patterns for Claude Desktop SSH sessions. On Claude Desktop v2.26454.0 or later, a value that Desktop can't read as a list of hosts, such as `true` or an object, counts as an empty array until you correct it. Because an empty array turns SSH sessions off, the mistake disables them. The exception is `null`, which counts as unset.